# Design note: where the workspace comes from on each cloud platform

The Anthropic Terraform provider takes a `workspace_id` in its provider block on every cloud platform. When you lay out configurations, decide first how the thing it names comes to exist.

## Claude Platform on AWS (`platform = "aws"`)

The first workspace is made in the AWS Console. Its ID becomes `workspace_id`, and its AWS region becomes `aws_region`.

Later workspaces can come from the `anthropic_workspace` resource, which places them in the provider block's `aws_region`. Plan for two configurations: one applies the resource, and another carries the new workspace's ID in its provider block.

## Claude Models on Google Cloud, Anthropic managed (`platform = "google_cloud"`)

You may point `workspace_id` at the Default Workspace. Alternatively, create another workspace in the Claude Console, or with `anthropic_workspace` in its own configuration.

The Terraform route has a permission requirement. The provider runs as the account behind Application Default Credentials, which needs an IAM role on the project. Because `anthropic_workspace` acts on the entire organization, as `anthropic_external_key` does, that account needs `roles/claude.admin` to manage it.

## Claude Managed Agents on Amazon Bedrock (`platform = "bedrock"`)

Here `workspace_id` names an Amazon Bedrock project, which the provider doesn't create, so any project you name has to be set up outside it. If the project doesn't exist, or if the AWS account lacks Claude Managed Agents in `aws_region`, a run that reads or deletes a resource halts with `Cannot tell whether the resource exists`. Terraform state keeps the resource in both cases.

A runbook for this platform should say to check `aws_region` and `workspace_id`, then retry the command. It should reserve `terraform state rm` for a resource that is gone.